Tomás is building a command-line assistant in Python and has hard-coded a menu of the message templates that his Model Context Protocol (MCP) server offers. Whenever a colleague adds a template on the server, his menu goes stale.

He can ask the server instead. In MCP these templates are called prompts, meaning sets of user and assistant messages that clients can use. A Python MCP client lists them with a short method that calls the session's `list_prompts()` function and returns the `prompts` attribute of the result:

```python
async def list_prompts(self) -> list[types.Prompt]:
    result = await self.session().list_prompts()
    return result.prompts
```

The method is asynchronous, so the session call is awaited. It returns a list of `types.Prompt` objects, and Tomás can build his menu from that list.